**Security briefing: formula injection in tabular-review output**

*Scope.* This briefing covers the formula injection defense in the Excel Output Spec of the tabular-review skill, part of the corporate-legal plugin in Anthropic's anthropics/claude-for-legal repository. Formula injection happens when text written into a spreadsheet cell is interpreted as a formula instead of displayed.

*Threat.* The spec treats counterparty-sourced text as attacker-controlled, and it names contract quotes, party names, registered agent data and CLM exports as examples. A cell that starts with a character such as `=`, `+`, `-`, `@`, a tab or a newline will be read as a formula or will break the row structure. Claude must therefore neutralize such text before writing any cell, whether the output is Excel, Sheets or CSV.

*Control.* The defense is a leading single quote:

```
'=SUM(A1:A10)
```

Written this way, the cell shows `=SUM(A1:A10)` as text and does not execute it.

*Coverage.* The prefix applies to every cell whose text comes from a document, a tool result or a user paste. Two kinds of content are treated as safe: column headers that Claude controls and computed values that Claude produces.

*CSV.* A CSV file needs a further step, which is escaping embedded commas, double quotes and newlines with RFC 4180 quoting.

*Status.* The spec says of this defense, "This is not optional." Its reasoning is that a spreadsheet the user opens in Excel that triggers a macro or exfiltrates data via DDE is a supply-chain attack on that user.